The Usage and Cost Analytics API, which is in beta, is supported on Claude Models on Google Cloud (Anthropic managed), the offering in which Anthropic runs the Claude API and a Google Cloud project provides access. The legacy Usage and Cost API is only partly supported there: its usage endpoint works, and no other endpoint of that legacy API is available on this platform.